The `agent.stream` span, which the Claude for M365 add-in sends to a custom OpenTelemetry collector once per main-conversation model call, describes the request and its outcome with these attributes:

- `model`: the model ID used.
- `max_tokens`: the maximum output tokens requested.
- `agent.message_count`: how many messages the conversation held when the stream started.
- `input_tokens` and `output_tokens`: the tokens billed in each direction.
- `stop_reason`: `end_turn`, `tool_use`, `max_tokens`, and similar values.

Sending spans to a custom collector is open to Claude Enterprise organizations and to direct-provider deployments on Amazon Bedrock, Google Cloud Vertex AI, Microsoft Foundry, or an LLM gateway.